**Authorization server cases and their connector procedures**

An OAuth authorization server needs a route on a Claude Enterprise MCP tunnel if it's inside your network or its source-IP allowlist blocks Anthropic. Its state selects how an MCP server's connector is added:

| State | Procedure |
| --- | --- |
| No route | Set up OAuth sign-in in place of the standard steps |
| Route, no split metadata | Set the **Tunnel OAuth configuration** in place of the standard steps |
| Route and split metadata | Check that `authorization_servers` lists that route's hostname, then use the standard steps |